A small manufacturer's office manager, who handles HR, is irritated when setup asks him to confirm a deadline he just gave. He wonders why one number deserves the interruption. The employment-legal plugin from the anthropics/claude-for-legal repository explains the reasoning in its `cold-start-interview` skill.

The interview writes his answers into the plugin's configuration file, CLAUDE.md, and every command in the plugin reads from that configuration. According to the skill, a wrong fact written into CLAUDE.md propagates into every future output, so a mistaken deadline would not stay confined to one answer. The skill calls catching such an error during setup "one of the highest-leverage moments in the product." For that reason it tells Claude to check legal facts that can be sanity-checked before writing them, and to tag conflicts `[premise flagged — verify]` for him to confirm.